Researching the experience of workers and owners, and moving capital to entrepreneurs that conventional finance overlooks, are the two halves of one community lender's work, and each half has its own tool built on Claude. Research relies on a voice survey tool called AIKKA. Lending is to be served by an underwriting co-pilot, still in early development when the Claude case study described it. The team behind both tools belongs to Pacific Community Ventures (PCV).